**Is there a ready-made React example for cloud recording controls in the Zoom Video SDK, and what do I pass into it?**

Yes. The cloud recording guide for the Zoom Video SDK for Web includes a TypeScript React component called `RecordingControls`. The guide belongs to the video-sdk skill of the partner-built Zoom plugin in the anthropics/knowledge-work-plugins repository. The component takes two props: `client`, typed as `typeof VideoClient`, and `isHost`, a boolean. Both `VideoClient` and `RecordingStatus` are imported from `@zoom/videosdk`:

```typescript
import React, { useState, useEffect } from 'react';
import { VideoClient, RecordingStatus } from '@zoom/videosdk';

interface RecordingControlsProps {
  client: typeof VideoClient;
  isHost: boolean;
}
```

The component itself is exported as `React.FC<RecordingControlsProps>`.